A supervising attorney at a legal clinic sees three different symbols beside her integrations after setting up a regulatory monitor, and she wants to know what each asks of her.

The `regulatory-legal` plugin's cold-start-interview skill, in the claude-for-legal repository, has Claude report each integration in this form:

```
- ✓ [Integration] — connected (tested)
- ⚪ [Integration] — configured but not verified. Open your MCP settings to confirm.
- ✗ [Integration] — not found. [Feature] will fall back to [manual alternative]. [How to connect.]
```

A ✓ means a test call succeeded. A ⚪ appears when Claude had no way to test the connector, and it comes with a one-line how-to for confirming it in her MCP settings. A ✗ means the integration was not found, and the line states the manual fallback for the feature and how to connect.